Old and new certificates overlap during a forward proxy CA (certificate authority) change for the MCP tunnel stack in Claude Enterprise, if you built images for that proxy. Ahead of the switch, you build with both, pin the digests, and apply the change. Once the proxy has its new CA, you drop the old certificate and repeat the build, pin, and apply. That overlap is the single occasion when two CAs sit in `forward-proxy-ca.crt`.